**Decision guide: where to go to change or check Claude Tag**

Claude Tag, Claude working in Slack channels on Team and Enterprise plans, is controlled from several places. Start from the need.

**"A channel needs a repository, a domain, or a plugin."** Use an access bundle, a named set of connections, repository grants, domains, plugins, and instructions. Attach it to the Slack page if every channel in the organization should get it, to a workspace for everything Claude Tag does in that paired workspace, or to a single channel. Bundles are Owner-only except on Enterprise, where a Claude Tag admin (a member whose custom role has the `Claude Tag Admin` permission) can manage them and a channel manager can create one for their assigned channel.

**"I want Claude Tag to use my own tools."** Use your personal connectors on claude.ai, which each user manages. They apply in your one-to-one direct messages with Claude Tag. In a channel or group DM they serve only your own tasks, and only after you allow it.

**"I want it to remember something or run a job every Monday."** Tell Claude Tag in the channel. Neither channel memory nor an individual routine is created on a settings page.

**"I need to review what it remembers or has scheduled."** An Owner finds memory files in the ⋯ menu on a workspace's or channel's page, and routines on the Activity page's Scheduled work tab.

**"How much are we spending?"** Open Analytics › Claude Tag. Anyone who can view the Analytics dashboard can see spend to date and projected, spend by channel, and spend by kind of work. The page is read-only. An Owner sets spend limits on the Usage page, under Organization settings › Usage.